# Troubleshooting: `canUseTool` is skipped for an `always_ask` tool

**Symptom.** In a TypeScript Agent SDK app, a tool on an in-process MCP server has `permission_policy: "always_ask"` in the server's `tools` policy list, yet Claude's call runs and the `canUseTool` approval callback never fires.

**Check versions first.** The policy list needs Agent SDK v0.3.301 or later and Claude Code v2.1.301 or later. If `pathToClaudeCodeExecutable` selects an older binary, the list is ignored. Neither `always_ask` nor `always_deny` is enforced, and calls follow the permission flow.

**In `auto` mode.** The auto mode classifier reviews the call and may allow it. Set `destructiveHint: true` in the tool's annotations so that Claude's calls arrive at the callback.

**In `plan` mode.** When auto mode is available and its plan-mode review is on, an `always_ask` tool annotated `readOnlyHint: true` is sent to the classifier, which may allow the call. Other `always_ask` tools reach the callback. For a read-only tool, keep `readOnlyHint: true` and add `destructiveHint: true` beside it.

**With the hint left out.** `ToolAnnotations` lists `true` as the default for `destructiveHint`, but for `always_ask` calls Claude Code treats an unset value as `false`. Write it explicitly for `auto` and `plan` mode.

**In `bypassPermissions` mode.** Look at the `CLAUDE_CODE_REMOTE` environment variable. When it is `true`, as in a cloud session, the call is approved without the callback, and no annotation changes that. Run the cloud session in `default` or `acceptEdits` mode instead. Anywhere else, `bypassPermissions` still sends the call to the callback.

**With plugins loaded.** A mod in a loaded plugin can also approve the call first.